Same part, half the quantity, a different finish, and a material market eighteen months older: an earlier order like that is a different job from the one being quoted. An estimator can judge its relevance only with all four facts in hand, and showing it without the differences would mislead. Hence the rule in Claude for Manufacturing's quote-build skill that every comparable comes with both the reason it was chosen and the ways the new job departs from it.